**Files that stay unchanged after a Claude Code checkpoint restore**

A tracked file can stay untouched by a code restore because of links: the path is or turned into a link or other non-regular file, or it sits behind a link in a folder writable by sandboxed commands. Location is another cause, when the directory changed after the checkpoint or the file is on another computer in a resumed session. Backups are the third, when one couldn't be read safely or a file couldn't be backed up, in which case files created since may also be kept. Claude Code's `/rewind` reports these as `Restored the code, but skipped N files`.